**Q: MCP server "disabled" vs "has stopped" in Claude Code. Same fix?**

No, the two messages about an MCP (Model Context Protocol) server call for different actions.

- `MCP server "<name>" is disabled — re-enable it via /mcp to use its tools`: the server is switched off. Run the `/mcp` command in Claude Code and re-enable it, and its tools become usable again.
- `MCP server "<name>" has stopped. Call one of its tools or reconnect it.`: the server is no longer running. You have two options, which are to call one of that server's tools or to reconnect the server.

In both messages, `<name>` is the server you need to act on.